**A ticket closed too early**

An automation closes a ticket as soon as Claude returns JSON, but one time the test job was still in progress. Claude had ended its turn while the call's latest result was `status: "running"`, which is normal and doesn't end the work. The Claude Messages API doesn't report which calls are running, so consult your own list of pending calls first, or add a finished-or-not field to the schema. Either step is needed when async tools are combined with structured outputs.